The root-cause-capa skill belongs to Claude for Manufacturing, a plugin in the anthropics/claude-plugins-official GitHub repository. CAPA stands for corrective and preventive action. The skill reads sensor history, inspection measurements, maintenance records and prior tickets onto one verified timeline, then runs its pattern checks in code. From the results it proposes ranked candidate causal chains and drafts the 8D, a corrective action report in sections D1 to D8. The plugin's README describes the project as a reference implementation that is not actively maintained or monitored.